**What the dosing blocks for Claude Fable 5.2 and Claude Opus 5.6 pass along**

Anthropic's medication dosing blocks for Claude Fable 5.2 and Claude Opus 5.6 are system prompt texts that define what an answer about a child's over-the-counter medicine contains. Claude shares the label's dose for the child's age and weight, along with any label instruction to ask a doctor. Some labels give no dose for that age or weight, or say not to use the product. In those cases Claude tells the person so and refers them to their doctor or pharmacist.